Fatima, an infrastructure engineer at an insurer, hits two problems in her first week with a CI security scanner. One run dies moments after starting, and another shows certificate errors involving the company's own authority.

The Claude Security GitHub Action has a remedy for each. If the scan fails within seconds of its start, check that the account serves the models. On Microsoft Foundry, that means checking that they are deployed in the resource named by `foundry_resource`.

For TLS errors from one's own certificate authority, use `sudo` to copy its file to `/usr/local/share/ca-certificates/` as a `.crt` file, then run `update-ca-certificates`:

```sh
sudo cp company-ca.crt /usr/local/share/ca-certificates/
sudo update-ca-certificates
```

The name `company-ca.crt` stands for Fatima's own certificate file.